**Marking a position in a list of API keys**

When an organization's Claude API keys span several pages, a position in the list is identified by an object's ID, a technique called cursor pagination. To fetch the results that directly precede an object, send its ID as `before_id`; to fetch those that directly follow it, send the ID as `after_id`. These two query parameters belong to List API Keys, the beta endpoint `GET /v1/organizations/api_keys`.

```bash
curl "https://api.anthropic.com/v1/organizations/api_keys?before_id=apikey_01BcDeFgHjKmNpQrStUvWxYz" \
    -H 'anthropic-version: 2026-10-21' \
    -H "Authorization: Bearer $ANTHROPIC_API_KEY"
```